Kofi, a legal operations analyst, is tidying entries that colleagues typed by hand: "live", "High", "reseller". He needs the accepted spellings so the register stays consistent.

The record format of the ai-governance-legal `/ai-inventory` skill in anthropics/claude-for-legal fixes the values for its EU AI Act fields:

```yaml
    status: in_production          # planned | in_development | in_production | deprecated
    eu_nexus: true                 # deployed, offered, or affects people in the EU/EEA
    role: deployer                 # provider | deployer | importer | distributor | authorized_rep | product_manufacturer
    tier: high_risk                # prohibited | high_risk | limited | minimal | gpai | gpai_systemic
```

The `status` field tracks the system's lifecycle, `role` is what the organization does with the system, and `tier` is its risk category, where `gpai` means general-purpose AI. The `eu_nexus` flag is true when the system is deployed in, offered in, or affects people in the EU/EEA.